**I'm new to this. I want people to sign in with Google when Claude Desktop uses Vertex AI. An old example config says `oauth`. Should I copy that?**

Write `inferenceCredentialKind: "interactive"` instead. Claude Desktop v1.40609.0 (2026-08-27) made `inferenceCredentialKind` accept `interactive` for Vertex AI, where it means Google sign-in, and deprecated the Vertex `oauth` value in its favor.

The example you found predates that change. `oauth` was accepted until October 7, 2026, 12:00 PM Pacific Time. After the cut-off it is reported as invalid, and the app derives the credential kind from whichever credential fields are present in the configuration, so the value you wrote no longer decides it.